Images returned by an MCP (Model Context Protocol) tool reach a Claude API beta Messages response as `type: "image"` blocks with a base64 image source. If an image is left out, a `text` block stands where it would have been. These blocks sit in a `content` array alongside other text blocks, although `content` can also be a plain string. The surrounding block adds `tool_use_id` and the boolean `is_error` (false by default), and its type is `mcp_tool_result`.